"Working with Claude Fable 5 in Claude Cowork" is an Anthropic article published on July 16, 2026. It described Claude Fable 5 as Anthropic's most capable generally available model and said the model was built for long-running, complex and asynchronous work. The article explains how to get the most out of Claude Fable 5 inside Claude Cowork, Anthropic's agentic AI system for knowledge work.